A contract-drafting tool lets editors add house-style rules during a session. The app tacks each rule onto its standing instructions, and every addition makes the long session process from scratch.

On the Claude Messages API, the top-level `system` field sits near the start of the prefix that prompt caching hashes. Even one appended sentence yields a different hash, so the request misses the cache for the system prompt and for all cached messages behind it.

A mid-conversation system message avoids this on supported models such as `claude-opus-5-6`. The rule goes at the end of `messages`, after the latest user turn:

```json
{"role": "system", "content": "Spell out numbers under ten in all clauses."}
```

Nothing before that message has changed, so the existing cache entry still matches. Only the new message counts as fresh input.